**Q: Tracking down where our old standalone Claude Design system moved is a hassle. Can I skip it and have `/design-sync` start fresh?**

You can. For a repository that used to sync to standalone Claude Design at claude.ai/design, which has closed, Claude Code asks where to sync when you run `/design-sync`. Rather than giving it the moved design system's link, ask for a new Design System artifact, the claude.ai artifact that holds your React components.

The cost is possible duplication. If the old design system has already moved, or its owner moves it later, you'll have two artifacts for one design system. Answering with the moved artifact's link from **Design systems** settings on claude.ai avoids that.